A Go developer at an insurance software firm collects bulk-written policy explainers from the Claude Message Batches API. Her script treats every `succeeded` result as finished, then guesses at truncation by checking whether the text ends with a period.

Her requests enable Resumable Messages (beta, header `resumption-2026-10-08`), so the results carry a direct signal. After the batch ends, she inspects the message of each `succeeded` result and looks inside `stop_details` for `resumption`. When that field is present and its `type` is `available`, the request paused before Claude finished its turn, and `token` contains the resumption token for continuing it.

Field names differ by SDK language. Go and C# use `StopDetails`, `Resumption` and `Token`, while Java and PHP use `stopDetails` for the outer field. A result marked `succeeded` can therefore be a paused turn, and her script moves those results into the next batch.